Work done in the earlier standalone Claude Science desktop app can be carried into Claude, now that access to this beta set of research tools is moving to claude.ai/science. A former desktop app user looking for how to make that transfer should consult the Claude Science migration FAQs. On Team and Enterprise plans, Claude Science also has to be turned on by an Owner or Primary Owner.